`LIMITED DATA` is a flag that the cold-start interview of the law-student plugin (Anthropic's claude-for-legal repository) puts on a student's practice profile when fewer than ten documents have been shared. The interview targets ten to twenty documents, including past outlines, old exams, graded essays, syllabi and papers the student wrote. With the flag set, the plugin's skills still work, but their outputs are thinner because they are pattern-matching on less of the student's actual work.